When a Zoom Meeting SDK app on Windows holds permission to stream but not to record, it can still receive raw meeting data, and it subscribes in the same way it would after starting raw recording. Only the start differs. The guide in the Zoom plugin for Claude has the app get an `IMeetingLiveStreamController` from `meetingService->GetMeetingLiveStreamController()` and then call `StartRawLiveStream()`.

```cpp
// If you have streaming permission instead of recording permission
IMeetingLiveStreamController* streamCtrl = meetingService->GetMeetingLiveStreamController();

SDKError err = streamCtrl->StartRawLiveStream();
```